# How to state the limits of three Claude Desktop on 3P settings before rollout

Before deploying managed configuration for Claude Desktop on 3P, write down what each boolean key leaves untouched, so that stakeholders do not expect more than it delivers.

1. **List the plugins that remain.** `userPluginUploadsEnabled` ("Allow user-added plugins", since version 1.37937.0) determines whether users can add plugins of their own. Off means that uploads are refused and every option for adding a plugin is hidden. Record that installed plugins stay in place and that plugins put on disk outside the app are not blocked or removed.

2. **Check the sign-in path.** That plugin key applies only in third-party mode. Choosing Claude.ai at sign-in lets a user leave the mode, so plan to use `deploymentMode` to prevent the exit.

3. **Separate unpacked from packaged extensions.** Turning off `developerModeEnabled` ("Allow Developer Mode", since 2.37337.1) takes away the app's developer tools and the option to install an unpacked extension. It does not stop unpacked extensions installed earlier, and it does not block a folder copied into the app's extensions folder. Packaged `.mcpb` extensions answer to `isDesktopExtensionEnabled` instead.

4. **Explain who sees incognito chats.** `incognitoChatsEnabled` ("Allow incognito chats", since 20.10192.0) stays off unless set to `true`. Once it is on, users can start chats that are kept out of their history, memory, and search. Tell users that the model provider still receives what any chat sends. Tell the operations team that the telemetry collector receives nothing of incognito chats and that one held on the user's computer leaves the organization no record.